A pull request that is already open before a developer has opened their laptop is the outcome promised in one Code w/ Claude 2026 session description. The work behind it is done by Claude Code, which reads the developer's repo and acts as what the description calls "a proactive teammate". The feature credited with this change is routines, and the session presenting them was titled "Stop babysitting your agents".